An agent with a large cached system prompt raises its effort setting between two Claude API calls. On Claude Sonnet 5.6, the system prompt and tools stay cached and just the messages can miss. On Claude Mythos 5, Claude Fable 5, Claude Sonnet 5, Claude Opus 5 or an earlier model, the tools and system prompt can miss along with the messages. Models outside that list behave like Claude Sonnet 5.6. The setting in question is top-level effort.